**Moving a file icon into a folder**

Carrying an icon from one spot to another needs a press, a movement and a release. When a start and an end point describe the gesture, Claude API computer use does it in one call, here with a modifier key held:

```json
{ "start_coordinate": [120, 240], "coordinate": [480, 240], "text": "ctrl" }
```

That input belongs to `left_click_drag` in `computer_toolset_20260801`, where `text` may be left out. For a gesture that this call can't express, the toolset provides `left_mouse_down` and `left_mouse_up`, which press and release the button separately at the cursor after `mouse_move` has placed it.